Interview and Debrief are the third and fourth of six stages in the `recruiting-pipeline` skill of Anthropic's HR plugin, published in the anthropics/knowledge-work-plugins repository. Interview covers on-site or panel interviews, and its key action is structured evaluation. Debrief is where the team makes its decision, and its key action is to calibrate feedback. These two stages come after Screen and before Offer.